Krishna Sudheendra, Chief Executive Officer of the global digital transformation company UST, is quoted in the UST case study on claude.com. The statement reads: "Combining Claude with UST's engineering and industry expertise lets us bring industry-specific platforms to market that help clients operationalize AI-led decisions safely and securely." It is the chief executive's own account of what pairing Claude with UST's expertise makes possible.